Priya, a platform engineer, has a script that handles her company's Claude API administration with an Admin API key. She wants to extend it to manage the issuers used for workload identity federation (WIF), and she plans to reuse that same key.

That plan will not work. The Claude API's federation issuer endpoints, which live under `/v1/organizations/federation_issuers`, do not accept Admin API keys. Each of them requires an OAuth access token that carries the `org:admin` scope.

Priya has two ways to obtain such a token. One is to log in with this command:

```
ant auth login --scope org:admin
```

The other is to get the token through a workload identity federation rule. The requirement covers all five issuer operations: creating, listing, retrieving, updating and archiving. Anthropic's guide "Manage WIF with the Admin API" covers the topic further.